When an objective pays for large substructures and a symmetric arrangement blocks them, the habit of assuming "symmetric = optimal" gives the wrong result. In such optimization problems over permutations or configurations, picking the identity, the diagonal or evenly spaced positions can often land on the worst case. The math-olympiad skill, from the plugin of that name in the GitHub repository anthropics/claude-plugins-official, records this warning in `known_constructions.md` under the heading "Spread vs cluster".